Over fifty turns, an application that cuts its Claude API history in its own code before each request restarts the prompt cache on every one of those turns. A smaller history does not have to be that expensive. Two server-side options limit restarts to the moments when history is actually reduced: context editing, at each clear of older content, and server-side compaction, at each summary. With context editing, each clear should remove enough to justify its restart, and recall should be checked on an eval.